**The two endpoints of the beta Models API**

`GET /v1/models` and `GET /v1/models/{model_id}` are the two endpoints of the beta Models API on Anthropic's Claude platform. The first, titled List Models in the API reference, lists the available models. The second, titled Get a Model, retrieves one specific model, identified by the `model_id` segment of the path. Both use the HTTP GET method.

```
GET /v1/models
GET /v1/models/{model_id}
```